Requests that customize sampling are rejected by Claude Sonnet 5 with a 400 error instead of being run. Three parameters trigger the rejection when they hold something other than their default value: `temperature`, `top_p`, and `top_k`. When an application that worked on an earlier Sonnet model starts failing on `claude-sonnet-5`, these three fields in its Claude API calls are worth checking.